Short-term tokens for Claude in Amazon Bedrock have two sources: the Amazon Bedrock console and AWS's token generator libraries. These bearer tokens, which AWS calls Amazon Bedrock API keys, work only in the AWS region where they were generated, so pick the region before creating one. The long-term type can be generated in the Amazon Bedrock console too. Instructions are in the API keys part of the Amazon Bedrock User Guide.